**I assumed `discovery` mode would work for any issuer URL I register in the Claude Console. Does the Idira SWA issuer really need to be on the public internet?**

For `discovery` mode, yes: it needs a public issuer, so that Anthropic can fetch your trust domain's public keys. You can test this by requesting the trust domain's `oidc_discovery_url` from outside your network with no credentials. If Anthropic can't reach your Idira Secure Workload Access issuer, Workload Identity Federation offers other ways to supply the keys. Set up the federation issuer with a different JWKS source mode, which is the setting for how Anthropic gets your issuer's public keys.